Hana, a curriculum designer at a tutoring company, has given her notice. For months she has been developing a chemistry course inside a private Claude project, and her successor, Marcus, is supposed to carry it on. Her first idea is to paste everything into a long document.

Changing the project's permissions hands over the work directly. In a Claude Team or Enterprise organization, a member who wants to pass on a private project has two options. She can set it so everyone in the organization can edit it, or she can invite specific users and grant them "Can edit" permissions. Hana invites Marcus and gives him "Can edit".

She does this before her last day, because a project that is still private becomes inaccessible to other members once she has been removed from the organization.